Code that picks a model and writes a system prompt at the moment a run starts has those settings in the wrong call for Claude Managed Agents (beta). Top-level `model`, `system` and `tools` do not belong in `sessions.create()`. If the aim is different values for just one session, the route is an override of the agent configuration for that session. Otherwise the settings, together with `mcp_servers` and `skills`, live on the persisted agent and are passed to `agents.create()` (`POST /v1/agents`).